"Your organization has disabled API key authentication" is a Claude Code authentication error. It means that the admin of your Console organization has turned off API key authentication, so the API rejects the key that Claude Code is sending. The message requires Claude Code v2.1.169 or later. A recovery hint follows the `·` separator and depends on where the key came from.